**How clients treat an invalid `x-mcp-header`**

`x-mcp-header` marks a Model Context Protocol (MCP) tool parameter for mirroring into an HTTP header, and its value is subject to constraints such as being non-empty. Under specification 2026-07-28, clients using the Streamable HTTP transport MUST reject a tool definition in which any value violates them. Rejection means the tool MUST be excluded from the result of `tools/list`. The client SHOULD also log a warning with the tool name and the reason. Clients on other transports, such as stdio, MAY ignore the annotation entirely.